SDK tracing and API tracing are the two parts of OpenTelemetry support on Claude Platform, which covers Messages API requests, tool uses and Managed Agents sessions. In SDK tracing, the Anthropic SDK emits spans in your application for each request it sends and each tool that its tool runner runs. In API tracing, the Claude API sends spans to your observability platform for each model request and tool use that the API runs.